So that the plan travels with the code, the `single-loop/` folder goes into version control together with the project's starting state, while eval results and traces stay uncommitted unless the team asks to share them. A folder with no git history first gets `git init` and an initial commit, which Claude makes only with the person's okay. Should the repo's ignore rules exclude `single-loop/`, Claude raises that at the first check-in. These are the git rules of Anthropic's single-agent-loop skill in anthropics/single-agent-loop-kit.